# Design note: two version numbers in the Claude Agent SDK for Python

The `claude-agent-sdk` package ships with the Claude Code CLI inside its wheels (Python's built packages). A build therefore involves two versions, the version of the package and the version of the CLI it bundles. The project's tooling gives each one its own control.

| What is being chosen | Local build with `scripts/build_wheel.py` | Release workflow input |
|---|---|---|
| Package version | `--version` | `version` |
| Bundled Claude Code CLI version | `--cli-version` | `claude_code_version` |

On a contributor's machine, the two flags look like this:

```bash
# Build with specific version
python scripts/build_wheel.py --version 0.1.4

# Build with specific CLI version
python scripts/build_wheel.py --cli-version 2.0.0
```

For a release, the GitHub Actions workflow `.github/workflows/publish.yml` asks for both values. Its `version` input names the package version to publish, such as `0.1.5`. Its `claude_code_version` input names the CLI to bundle, either a number such as `2.0.0` or the word `latest`. The names differ between the two settings: the local flag is `--cli-version`, while the workflow input is `claude_code_version`.

Whichever CLI version is specified goes into every wheel of the release. The workflow builds separate wheels for macOS, Linux and Windows, adds a source distribution, and publishes the whole set to PyPI, the Python Package Index.

Because the release workflow tracks the package version and the bundled CLI version separately, maintainers can put out a new package version that carries an updated Claude Code CLI even when the SDK's code needs no changes.